The documents for Hana's employment matter are scattered. She has two paths she can paste in today, a folder for the matter, and a company drive that may not be reachable. The same termination meeting also appears in three separate emails.

The `/chronology` skill in the litigation-legal plugin, from Anthropic's anthropics/claude-for-legal repository, identifies sources in a fixed order. Paths the user provided in the session come first, then the default matter folder, then the sources declared in the plugin's `CLAUDE.md` configuration file.

From each readable source, the skill extracts dated events. A source it cannot reach is noted under Gaps, so Hana can see that the drive was not read. Duplicate events are merged, and each event keeps a list of its sources. Her termination meeting would appear once, with all three emails listed against it.